**Speko: a voice platform in the Claude marketplace**

Speko is a plugin listed in the Claude marketplace. Once a user connects it, Claude can work with sound in three ways: it can make phone calls, transcribe audio and narrate text.

The marketplace listing describes Speko as a voice AI platform for voice agents that make and take phone calls. According to the listing, one API spans three families of models:

- 73 text-to-speech models, which turn written words into spoken audio
- 54 speech-to-text models, which turn spoken audio into written words
- 20 speech-to-speech models, which take speech in and give speech out

Each of the plugin's three headline capabilities starts from something the user types or pastes into the conversation.

*Calling.* A user can say "Call this number and ask if they are open on Sunday." Claude places the call from a number on the user's Speko account. It then brings back both the transcript and the recording.

*Transcription.* The user pastes a link to a recording and asks for a transcript. The listing's examples use Dropbox and Drive, as in "Transcribe this Dropbox recording with word timestamps." A word timestamp marks where in the audio a given word occurs.

*Narration.* The user pastes a script, picks one of 100+ voices and receives the audio file.

The three tasks differ in what they return. A call yields text and audio together, a transcription yields timed text from existing audio, and a narration yields new audio from existing text.